Two divisions of an industrial equipment company both gave their sellers the same AI assistant. One reports that it takes on substantial work, and the other says it is only mildly useful. Paulo, who runs sales operations, has been asked to explain the gap.

Anthropic's article "Building an AI-native revenue organization" (September 15, 2026) offers an explanation to test. Anthropic argues that how much a sales organization gets out of Claude depends on what the organization has built around it. It names two things. The first is which systems Claude can read and write. The second is whether Claude has the access and controls to take on more complex work. Paulo can compare the divisions on those points: list the systems Claude can read in each, the systems it can write to, and the access and controls each division has set up.